**`403` versus `401` for plugin administration**

`403` in the Plugins API for Claude Enterprise means either that the key lacks the required scope or that the request tries a forbidden action on a member's plugin or personal marketplace. The forbidden actions are uploading to it, changing its served version, and setting its default. Deleting a member's plugin is permitted. `401` is about the credential itself: the `x-api-key` header is missing, or the key is not recognized.